**What makes Access Transparency events "tamper-evident"? I've seen the word but not the mechanism.**

The mechanism is your organization's transparency log, which is in beta. Access Transparency reports human access by Anthropic personnel as events on the Compliance API Activity Feed, and it also commits events to this log. The log is append-only and signed, and you can verify it independently of Anthropic's serving systems.

Timing limits what it holds. An event is committed to the log only if it is recorded after your organization's log is created. Events recorded before that point aren't committed, so the log can't be used to verify them.